**I read a Zoom blog post about using Scribe for post-call summaries and support QA. So Scribe has endpoints for those now?**

No, blog framing of that kind does not add endpoints. The Scribe skill in the partner-built Zoom plugin for Claude notes that some Zoom AI Services and Scribe blog material places Scribe, Zoom's file/storage transcription service, inside broader voice-insights workflows. Its examples are post-call summaries, ticket enrichment, compliance logging, searchable archives, customer-support QA pipelines, and sentiment- or keyword-driven downstream analytics. The skill accepts these as valid architectural use cases, so a system that includes Scribe can be designed around them. It also states that they do not expand the currently documented Scribe endpoint surface.